Running Anthropic's computer use reference implementation with the `computer_toolset_20260801` toolset takes two steps in order. Start by picking a model that supports it. Claude Opus 4.7, Claude Opus 4.6, Claude Sonnet 4.6 and Claude Opus 4.5 don't qualify, because they support computer use only through `computer_20251124`, which requires a beta header. Next, open the web interface's sidebar and select the toolset under **Tool Versions**.